# Questions and Answers: Project Conventions in the zoom-meeting-sdk-windows Skill

The zoom-meeting-sdk-windows skill covers the Zoom Meeting SDK for Windows within the partner-built Zoom plugin in Anthropic's knowledge-work-plugins repository.

**Which trigger phrases does the skill list?**
It lists five: "meeting sdk windows", "windows meeting sdk", "windows meeting bot", "c++ meeting sdk windows" and "custom ui meeting windows". Its front matter also sets `user-invocable: false`.

**Why does it favor a `.sln` and `.vcxproj` project over CMake?**
The skill argues that the native Visual Studio format spares developers extra CMake tooling and a configuration step, and that double-clicking the `.sln` opens the project in Visual Studio. It adds that the Property Pages UI makes include directories, library directories and preprocessor defines easier to see and edit. It also considers the format more standard and familiar for Windows C++ developers, and easier to understand and maintain.

**How is `config.json` entered in the `.vcxproj`?**
The file is included as a `<None>` item with a copy setting of `PreserveNewest`:

```xml
<None Include="config.json">
  <CopyToOutputDirectory>PreserveNewest</CopyToOutputDirectory>
</None>
```

**What makes the file appear under a "Config" folder in Solution Explorer?**
Two entries in the `.vcxproj.filters` file do this, each inside an `<ItemGroup>`. One declares the filter and gives it a GUID as its unique identifier:

```xml
<Filter Include="Config">
  <UniqueIdentifier>{GUID-HERE}</UniqueIdentifier>
</Filter>
```

The other assigns `config.json` to that filter:

```xml
<None Include="config.json">
  <Filter>Config</Filter>
</None>
```